Claude Platform on AWS pairs the complete set of Claude Platform features with three things drawn from AWS: authentication, billing, and commitment retirement. Commitment retirement here means that what a customer pays counts toward the commitments it already has with AWS. Anthropic described the offering this way when it became generally available.